Guests of a wedding-planning app occasionally see "request declined," although the developer arranged for a second model to step in whenever the first one says no. On the Claude API that arrangement is called fallback, and a refusal can still get through it. The response shows which cause applies. From most to least common, the likely causes are:

1. Every model declined the request.
2. Server-side fallback excludes the refusal's category and never retries it.
3. Server-side fallback is set to `"default"`, and the category has no recommended model.
4. The fallback model couldn't run, for example because it was rate limited or overloaded.
5. The request was sent without fallback, perhaps by a retry handler, background worker, or subagent.

Once the cause is known, the developer retries on another model in the app's own code, provided the category allows a retry.